**Q: A colleague told me that if the Claude Office add-in reaches Bedrock through `aws_role_arn`, our Entra app doesn't need any API permissions added at all. That sounded too easy. Is it true?**

A: Your colleague is right. The `aws_role_arn` manifest key corresponds to Bedrock WIF, or workload identity federation. For that use case, the claude-for-msft-365-install plugin states that your Entra app needs no API permissions, because the ID token alone serves as the web identity. The closing step still applies, as it does in all cases: finish on the *API permissions* page with **Grant admin consent** for your tenant.